Failures and recoveries of two kinds can reach an organization webhook endpoint (beta on the Claude API). In one, a bucket used for customer-owned storage fails the check that Anthropic runs daily, then passes it again. In the other, your key management service repeatedly refuses a customer-managed encryption key, and later the key works. To receive either group, list its event types in the endpoint's `enabled_events` as you create the endpoint or in a later update.